Yusuf watched a teammate skip between exchanges in a long Claude Code session with a single keystroke in iTerm2. On his own Mac, in the built-in Terminal app with VoiceOver, nothing similar works, and switching to WezTerm didn't help.

Jumping between turns relies on OSC 133 shell-integration markers, which Claude Code emits at turn boundaries so that a terminal's jump-to-previous-prompt key can move between them. Both of Yusuf's terminals are exceptions, for different reasons. macOS Terminal doesn't act on the markers, and Claude Code doesn't emit them in WezTerm.

The alternative is search. In screen reader mode, which he starts with `claude --ax-screen-reader`, every message he sends begins with the label `you:`, and everything printed stays in the terminal's scrollback. Yusuf searches the scrollback for `you:` and steps through the matches to reach each of his earlier messages.